Kwame is benchmarking Claude API calls in Python by wrapping each one in a timer. He worries that a request which fails and gets retried inside the SDK would be logged as one very slow call and skew his numbers.

The Claude Cookbook notebook "Latency Optimization on the Claude API" handles this when it creates the client with the `anthropic` Python SDK (2.2.0 or later):

```python
import anthropic

client = anthropic.Anthropic(max_retries=0)
```

Setting `max_retries=0` turns the SDK's retries off. The notebook doesn't give up on retrying, though. Its own timing function, `timed_stream()`, retries outside the timing. Kwame can follow the same pattern: disable retries on the client, and have his benchmark code repeat a failed call outside the window that he measures.